**Matching a retrieval need to a pipeline builder**

An agent on Claude Managed Agents may need to find MongoDB documents by meaning, by keyword, by both at once, or by relationship. The Claude Cookbook's MongoDB Atlas fraud-review recipe covers each case with a Python function that builds an aggregation pipeline. Searching by embedding uses `$vectorSearch`, produced by `build_vector_pipeline`. Keyword matching uses `$search`, from `build_lexical_pipeline`. Combining the two by reciprocal rank fusion requires `$rankFusion` on MongoDB 8.0+, and `build_rank_fusion_pipeline` writes it. Following links between documents takes `$graphLookup`, which comes from `build_graph_pipeline`.